**The `skills.authoring` slug**

`skills.authoring` is a slug for `disabled_features`, the configuration key that admins use to turn off individual features of the Claude for M365 add-ins (Claude for Excel, PowerPoint, Word, and Outlook). When listed, it blocks three actions: creating skills, editing skills, and uploading skills. It does not affect running the skills that an admin has provisioned, which users can still use.